# The agent object that Archive Agent returns

In the beta Claude API, a Managed Agents agent is archived by posting to `/v1/agents/{agent_id}/archive`, an operation named Archive Agent. Its reply is an agent object whose type is named `BetaManagedAgentsAgent`. That type represents a Managed Agents `agent`, and the sample 200 response labels itself with `"type": "agent"`.

The sample response has sixteen top-level fields, which are easier to remember in groups.

**Identity and labels:** `id` (for instance `agent_011CZkYpogX7uDKUyvBTophP`), `type`, `name`, `description`, `metadata` and `version`.

**Timestamps:** `created_at`, `updated_at` and `archived_at`. The first two hold values such as `2026-03-15T10:00:00Z`, while `archived_at` is `null` in the sample.

**Configuration:** `model`, `system`, `tools`, `skills`, `mcp_servers`, `multiagent` and `execution_identity`.

Two of the configuration fields are nested objects where a reader might expect plain strings. The `model` field holds four keys, and the model name sits in its `id` key. The `execution_identity` field holds a single `type` key:

```json
{
  "execution_identity": {
    "type": "service_account"
  },
  "model": {
    "id": "claude-opus-5-5",
    "effort": {
      "type": "low"
    },
    "inference_geo": "inference_geo",
    "speed": "standard"
  }
}
```

Within `model`, `effort` is itself an object, so the value `low` is found at `model.effort.type`. The `speed` key is the string `standard`, and `inference_geo` is also a string. These values describe the sample agent, which is configured with `claude-opus-5-5`.